An on-call engineer at a small startup knows that his agent's logs are addressed to a destination with a slightly wrong name. He wants the precise lines to change and the command that makes the change take effect.

He is running the Long-Horizon Coding Agent Demo (anthropics/riv2025-long-horizon-coding-agent-demo, now archived and unmaintained). AWS Bedrock AgentCore names its CloudWatch log group with a `-DEFAULT` suffix, and the Makefile had left it off. The fix in LEARNINGS.md adds the suffix to both OTEL environment variables, the settings that direct log export:

```makefile
OTEL_RESOURCE_ATTRIBUTES = \
  service.name=$(AGENT_NAME),\
  aws.log.group.names=/aws/bedrock-agentcore/runtimes/$(AGENT_RUNTIME_ID)-DEFAULT

OTEL_EXPORTER_OTLP_LOGS_HEADERS = \
  x-aws-log-group=/aws/bedrock-agentcore/runtimes/$(AGENT_RUNTIME_ID)-DEFAULT,\
  x-aws-log-stream=runtime-logs,\
  x-aws-metric-namespace=bedrock-agentcore
```

He then applies the edit with `make update-runtime-env`. The header matters because the ADOT sidecar reads `x-aws-log-group` to decide where logs go, and a wrong name had kept all container logs out of CloudWatch.